The Configuration Interaction Audit in the Claude Security plugin for Claude Code takes a firm position on how to handle an inconsistent configuration: rejection is preferred over silent correction. Its stated reason is that "a silently corrected configuration is itself a surprise to the operator." When Claude designs a fix under this audit, it therefore favors refusing the bad option combination at load, with a clear error, over code that quietly adjusts the values the operator set.